Deciding which compliance gap to fix first depends on more than counting them. A gap ranks high when an effective date, active enforcement and real penalties combine into a "hard deadline with teeth". Cost relative to impact comes next, since rewording a policy is cheap while rebuilding a product is not. Work already partly finished also counts: a company 80% there for GDPR may face only a small delta under a state law. These are the three prioritization criteria of reg-gap-analysis, a skill in Anthropic's claude-for-legal privacy-legal plugin.